# Worked example: Claude Code runner shutdown timing as environment variables

An operator configures the self-hosted runner, which executes Claude Code cloud sessions (public beta, Team and Enterprise plans), through Helm values. Duration flags take minutes or seconds, but variables ending in `_MS` always take milliseconds, and a flag overrides its variable when both are present.

## Fleet A: two minutes to finish

`--drain-wait-sec 120` becomes 120 × 1,000 milliseconds:

```yaml
SELF_HOSTED_RUNNER_DRAIN_WAIT_MS: "120000"
SELF_HOSTED_RUNNER_DRAIN_MARKER_FILE: "/run/host/draining"
```

`SIGTERM` starts the drain, and the runner gives each session's in-flight turn and background tasks up to 120 seconds before terminating the child (the default is `0`). A background task that just ended still counts as running until the follow-up turn reading its result begins, bounded by `SELF_HOSTED_RUNNER_BG_RESULT_GRACE_MS`. The operator raises the stop timeout as well.

The marker file (v2.1.271 or later) is written by the host ahead of `SIGTERM`, on a local filesystem path that sessions can't write to. Its presence when the drain starts makes the runner report a host drain to Anthropic instead of a plain shutdown signal. The 120-second hold runs the same either way.

## Fleet B: thirty more minutes of service

`--defer-shutdown-max-min 30` becomes 30 × 60,000 milliseconds:

```yaml
SELF_HOSTED_RUNNER_DEFER_SHUTDOWN_MAX_MS: "1800000"
```

With v2.1.238 or later, the first `SIGTERM` or `SIGINT` no longer drains attached sessions. The runner keeps serving them, releases any still attached after 30 minutes, and exits. The host's stop timeout should be raised before this is set. The default `0` disables deferral.

## The unit mistake

Writing `"30"` in fleet B would mean 30 milliseconds. Likewise `SELF_HOSTED_RUNNER_STARTUP_TIMEOUT_MS: "15"` is 15 milliseconds rather than the 15-minute default.